**Should the old statement stay in the policy?**

*I pasted the workspace-limited `AllowAnthropicCMEKCrypto` statement under the original one in our AWS KMS key policy draft. Now two statements share a name. Which do I keep?*

Keep the workspace-limited one and remove the original from your draft. The new statement is a replacement: it takes the place of the statement with that same `Sid` (the statement's identifier) in the key policy for your Anthropic customer-managed encryption key (CMEK). Fill it in with your Anthropic organization ID and the compartment ID of every workspace that uses the key.

Before saving, check whether the key already protects data. If it does, the swap alone is incomplete, and the policy needs one more statement as well.